An application using Claude Haiku 5.5, Claude Sonnet 5.5 or Claude Sonnet 5.6 on Claude Models on Google Cloud (Anthropic managed) can choose effort per message. So can one using Claude Opus 5, 5.5 or 5.6, Claude Fable 5.1 or 5.2, or Claude Mythos 5.1 or 5.2. The capability is a beta on this platform and those ten models are the ones listed for it. It works by placing `effort` in the `output_config` of a system message.